To let Claude reach one more host with an existing credential, have the secret at hand before you start. Sending only the longer host list isn't enough, and no API response returns the secret for you to reuse. Adding a host belongs to the group of Claude Tag Bundle credential updates that must also send the secret in the Claude Tag API (beta, Claude Enterprise only).